# Design note: recurring SOX controls documentation with Claude Cowork

**Goal.** Each new process walkthrough should get a narrative, a risk and control matrix (RCM) and a flowchart in the team's format, without someone prompting by hand.

**Components.** The design uses `/controls-package`, a custom skill the team saved with its RCM columns, control-ID scheme and narrative voice, plus a Claude Cowork scheduled task. Process owners drop walkthrough notes in a parent Controls folder, and Claude needs access to that folder.

**Schedule.** A scheduled task is created by opening Scheduled in the sidebar or by asking Claude:

```text
Set up a scheduled task for weekdays at 9am: check Controls for any new walkthrough file, run /controls-package against it, and write the narrative, RCM, and flowchart to a subfolder named for the process. Skip any walkthrough older than its package, and never overwrite an existing file.
```

The last sentence carries two safeguards. Walkthroughs older than their package are passed over, and files already written are left intact.

**Operating constraint.** Because the Controls folder is on a computer, that computer must be on and awake, with the Claude desktop app open, for the task to access it.

**System access.** Where Claude should work directly with other systems, a connector is added for each tool. Permissions and access stay under the user's control.

**Consistency across owners.** The skill can also be shared with teammates. Every process owner then produces the same package, and internal audit receives one format throughout the cycle.